Before writing any code, a product engineer at a tour company wants to sketch what should happen when a customer types "What's the weather like in Tokyo?" into an assistant that has many functions and is not shown them all in advance.

Client-side tool search fits, as laid out in the Claude Cookbook recipe "Tool search with embeddings" (November 24, 2025), which uses the Anthropic Python SDK with `claude-sonnet-5-5`. "Client-side" means her own code runs the search. The intended flow has three steps:

1. Claude calls `tool_search`, a tool whose job is finding other tools, to look for weather tools.
2. Claude receives the weather tool definitions in the tool result.
3. Claude uses one of the discovered tools.

Step 2 relies on a beta header:

```python
extra_headers={"anthropic-beta": "advanced-tool-use-2025-11-20"}
```

This is the intended path. In the recipe's recorded run of that question, Claude called `get_weather` directly.